**Code review: a script-installed Claude Desktop configuration file for v6.6395.0**

The pull request installs this JSON file by script on machines moving to Claude Desktop v6.6395.0 (2026-11-17):

```json
{
  "workspace": { "autoModeClassifierModel": "<string>" },
  "builtinBrowser": { "clientCertificateHosts": ["<string>"] },
  "authentication": { "enforceConsoleSignInOrgList": true },
  "appearance": { "deploymentLogo": "<string>" }
}
```

**Paths.** All four match the keys that v5.11492.0 (2026-11-12) added: `autoModeClassifierModel`, `builtinBrowserClientCertificateHosts`, `enforceConsoleSignInOrgList` (which enforces Required organization for Claude Console sign-in) and `deploymentLogo`. However, that release ignored the two middle keys in a local configuration file. The host list needed machine-wide device management, and the sign-in boolean needed a device profile.

**Missing key.** The fifth key listed in that release was `remoteFileDownloads`, a beta enum taking `all`, `limited` or `none`, already read since 5.1231.0. From v6.6395.0, leaving it unset allowed all but blocked file types from SSH hosts and WSL in Code. Device policy for the app, a configuration server, the Admin Console or managed Claude Code settings kept it `limited`, but a script-installed file did not. To keep `limited`, add:

```json
{ "codeSurface": { "remoteFileDownloads": "limited" } }
```

**Tool names.** The author asked whether existing `ProposeGoal` entries in `builtinToolPolicy` and `disabledBuiltinTools` must change. Version 6.6395.0 replaced that name with `SetGoal` and still accepted the old one, so renaming does not block the merge.

**Schema validation.** The author also plans to check local (`stdio`) `managedMcpServers` entries against the published bootstrap schemas. From v5.11492.0 those schemas required `command` or `platformOverrides` on such an entry. They did not inspect the contents of `platformOverrides`, so the app could still drop an entry that passed validation.